**`sshHostProgramsPreinstalled` in Claude Desktop on 3P**

`sshHostProgramsPreinstalled` is a boolean managed-configuration key for Claude Desktop on 3P (third-party deployments), shown as "Use preinstalled programs on SSH hosts" and available since version 6.6395.0. With it on, the app runs Claude's helper on an SSH host only from the root-owned folder `/usr/libexec/claude-desktop-ssh`, which the administrator fills. Claude Code comes from that folder too, unless a launcher on the host locates it. The app uploads neither program. macOS hosts, Windows hosts and unprepared hosts are refused. The key does not stop code run as the user.